**When External Key validation runs out of time**

Waiting a moment and then resending the request is the advised response when Anthropic's validation of an External Key doesn't complete in time. In that case the Claude API refuses the request and answers with HTTP status 400. The External Keys endpoints label this case `external_key_validation_timed_out`, a separate code from `external_key_validation_failed`, which is used when the key fails validation.